**How to restore risk detection on a Kubernetes deployment of self-hosted Managed Agents**

These steps apply when a self-hosted Claude Managed Agents server runs on Kubernetes and its console shows no risk detection, the feature that checks agent sessions and flags high-risk ones.

1. **Read the logs first.** Do this before restarting any server:

   ```bash
   kubectl -n cma-server logs -l anthropic.com/role=server --tail=-1 --prefix
   ```

2. **Rule out setups where the feature is off.** A server that uses your own authorization service has no risk detection. The same holds for a server configured for several tenants or configured to reject calls with no workspace, and for these two the startup log contains `risk_detection.serve stays off`.

3. **Rerun the migration if the log says `the database has not applied`.** On Kubernetes, applying the change to the deployment runs the migration. A deployment that uses neither Kubernetes nor Docker Compose runs `cma-server migrate` and then restarts the servers.

4. **Grant privileges if the log says `lacks privileges` or `could not be checked`.** The database role that the servers use needs privileges on the new tables. Put that role's name in `migrate.grantTo` in your values file, and apply the change. Teams that run `cma-server migrate` themselves set `CMA_STORE__MIGRATE_GRANT_TO` to the servers' role, run the command as the role that owns the tables, and restart the servers afterward.

5. **Inspect every proxy in front of the server.** Each one must pass requests for `/cma-server/console/features` together with the caller's `Authorization` header.